Sibling organizations under one Claude Enterprise parent can differ in whether the Compliance API records their activity. It can be on in a single linked Claude Console organization, with no way for that organization to turn it off, and without spreading to the parent or the others. What it records can become visible upward: once the parent turns the API on, a parent key reads those activities, past ones too. The trigger for this state is that organization's acceptance of the Enterprise Frontier Safeguards (EFS) and Enterprise Data Controls terms.